A chief executive preparing for a board meeting sees that her drug's trial reported a higher response rate than a rival's trial, and she wants the report to say her drug is better.

A competitive map written under the asset-comps synthesis phase, from the anthropics/life-sciences GitHub repository, may not say that on those figures. Its rule is that only a head-to-head trial supports saying one drug outperforms another. When the figures come from separate trials, Claude is told to say so, to name the differences that matter, and not to rank the drugs on those figures. The differences it lists are population, prior therapy, endpoint definition and length of follow-up. The executive's map would show both response rates, state that they come from separate trials and describe how those trials differed. A claim of superiority would need a trial that tested the two drugs against each other.